An operations manager exports travel totals, looks up each person's budget exception, and compares the two columns by hand in a spreadsheet. A developer on his team wants an agent to do the comparison in code.

The November 2025 Claude Cookbook example of Programmatic Tool Calling (PTC) does this on a mock expense API. PTC lets Claude write code that calls tools within the Code Execution environment. The example's `get_custom_budget` tool takes one input, `user_id`, as in `{"user_id": "ENG003"}`, and checks whether that employee has a custom travel budget instead of the standard $5,000 quarterly limit. The Python script written by `claude-sonnet-4-6` parsed each result and read two values:

```python
budget_info = json.loads(budget_results[i])
actual_budget = budget_info['travel_budget']
travel_total = exceeded_amounts[emp_id]['travel_total']
```

`budget_results` held the tool results and `exceeded_amounts` held each employee's total. The script then compared `travel_total` with the budget inside the code execution environment.